**Q: Our team likes its current eval output format. We'd have to give it up to use the single-agent-loop-kit's comparison script, wouldn't we?**

You wouldn't. The Baseline step of Anthropic's single-agent-loop-kit says that a team with a results format it likes keeps it and writes a small adapter that emits the kit's result rows, which are one JSON row per task and rep. To see what the adapter has to produce, ask the comparison script, which lists the fields it reads:

```
python3 <skill folder>/scripts/compare.py --help
```

Replace `<skill folder>` with the location of the kit's skill.